Claude Tag is an Anthropic product for adding Claude to a Slack channel, where it works alongside the team that uses that channel. It joins a conversation in two ways. Someone can @-mention Claude, and it responds. Claude can also respond proactively, without being tagged, when it thinks it can be helpful.